A recipe assistant built in C# sends Claude a long, cached prompt on every turn. The developer suspects the cache is not behaving as intended between consecutive calls and has been comparing request bodies by eye.

Cache diagnostics on Claude Platform is the feature meant for investigating the cache. In the Anthropic C# SDK it is switched on with a `Diagnostics` property that names an earlier message through `PreviousMessageID`:

```csharp
Diagnostics = new() { PreviousMessageID = previousId }, // id of the earlier message
```

The feature is non-beta, so the recipe assistant keeps calling `client.Messages.*` with the types from `Anthropic.Models.Messages` and has no reason to move to the beta client path. Two related types appear in this kind of code: `CacheControlEphemeral` and `ContentBlockParam`.